Backdrop, the BasaltLabs plugin for Claude Desktop, is used in two steps. First the user picks an animated background from the plugin's gallery. Next the user pastes the command that belongs to that background. After that, the background moves behind the chat in the Code tab of Claude Desktop.